**Why conversation history should be stored as wire JSON**

Loading stored messages into application classes and writing them out again can quietly change them: a `.strip()` trims text, JSON re-encoding reformats numbers, and `from_dict`/`to_dict` conversions coerce keys or disturb interior whitespace. Preserved thinking on the Claude API treats such differences as edits, since a `thinking` block's `signature` records the conversation before it. Save the JSON that went over the wire and send that same JSON on later requests, without reconstructing messages from domain objects. When small changes are scattered across many messages this way, the diagnosis is `reserialized` (kind `blocks_modified`).